A data engineer at an exchange has a question about citing sources in tool results returned over the Model Context Protocol (MCP). She would like it discussed at the next finance community meeting and has been hunting for a submission form or an organizer's email address.

In the MCP Financial Services Interest Group (FSIG), agenda ideas go through Discord. Ahead of each meeting, the Facilitators who lead the group invite suggestions in a thread in the `#financial-services-ig` channel on the MCP Contributors Discord. Anyone can reply there with topics or questions, so she finds the thread for the upcoming meeting and posts hers. If she has taken part in the MCP Security IG or Authorization IG (two other Interest Groups), the routine will look familiar, because FSIG's Discord-first agenda workflow follows the approaches those groups use.